# Rollout plan: one Claude Enterprise MCP tunnel, three hosts, a private registry

A platform team will run an MCP tunnel stack on three Linux hosts with Docker Compose 2.24 or later. It has copied the verified release to its own registry.

**Stage 1: Review the files.** The `.env` file, `docker-compose.yaml` and the `config` and `data` directories make up a reference deployment, and the team is responsible for adapting it to the organization's security requirements. The starting point is the `x-hardening` anchor, which every service merges through `<<: *hardening`. It sets user `65532:65532`, `read_only: true`, `no-new-privileges:true` and `cap_drop` of `ALL`, and it limits logs with `max-size: "10m"` and `max-file: "3"`.

**Stage 2: Check the directory name.** If the first host already runs a stack from a directory named `mcp-tunnel`, the team chooses another install name. Repeating the name would replace that stack's containers and could overwrite its files.

**Stage 3: Prepare the first host.** No such stack exists here, so the default name is safe:

```bash
mkdir -p mcp-tunnel/config && cd mcp-tunnel
sudo install -d -m 0700 -o 65532 -g 65532 data
```

The owner of `data` matches the user that the containers run as.

**Stage 4: Set the images.** In `.env`, `PROXY_IMAGE` names the `tunnel-gateway` image and `TUNNEL_CLIENT_IMAGE` names the `tunnel-client` image, each by digest. The team enters its copies' addresses in place of the defaults under `us-docker.pkg.dev/anthropic-public-registry/images/`. Images built for a forward proxy would be written as `<repository>@<digest>`, with a registry sign-in on each host.

**Stage 5: Extend.** Once the first host is set up, the second and third follow the add-a-host procedure.